A developer who wants support agents and customers to browse the same page together in real time, so that problems get resolved and forms get filled in with an agent's help, can find a worked guide in anthropics/knowledge-work-plugins on GitHub. It belongs to the partner-built Zoom plugin for Claude, kept in the directory `partner-built/zoom-plugin`. The file to open there is the use-case guide `skills/general/use-cases/customer-support-cobrowsing.md`.